An `at capacity` line in the log, or a missing `relay authenticated`, means that a connect token replacement on a Docker Compose install of a Claude Enterprise MCP tunnel needs troubleshooting against the list of tunnel client errors. Both conditions are checked after the new token is stored and the client is recreated, with these commands run from the deployment directory:

```bash
docker compose up -d --force-recreate --no-deps tunnel-client
docker compose logs tunnel-client
```

The service that both commands target is `tunnel-client`.